SEO Optimize Listing for Etsy, a Claude marketplace plugin for optimizing Etsy listings for search, includes five skills. They are category-and-attributes, check-listing-seo, improve-description, optimize-many-listings and write-title-and-tags. Each one covers a separate part of the work, from reviewing a single listing's SEO to improving many listings in one go.